**Chat and session tag values on past usage**

Chat and session tag reports leave earlier usage under the value it already had. Two later actions don't reassign it: changing the tag, and moving the chat or session into a claude.ai project or out of one. The rule has an exception, since some older usage doesn't follow it after a move. These Usage and Cost Analytics API reports are in beta for eligible Claude Enterprise organizations.